**Q: We're expanding our Claude Enterprise MCP tunnel beyond one Docker Compose machine. My plan was to repeat the full setup, Create tunnel included. Right?**

Leave out **Create tunnel**, since one tunnel can have more than one install. What you do depends on what you're adding.

For one more host beside the running Docker Compose install, use the "add a host" procedure in place of the full setup. It copies the first host's files.

For another install of the same tunnel, follow the full setup with one change: the Owner opens the existing tunnel's page in claude.ai, creates a new connect token (the token a tunnel client connects with), and names it for that install. You deploy with the same tunnel ID and domain.